A logistics company keeps two collections of notes on Amazon Bedrock, one for warehouse procedures and one for carrier rules. Devon, a backend developer, is writing the code that adds a new note and looks through the request body for a field that picks the collection. He finds only `content` and `path`.

In the Claude API's beta Create a Memory endpoint on Amazon Bedrock, the destination is chosen in the URL. Each collection is a memory store, and the `memory_store_id` path parameter is a string holding the ID of the store to create the memory in. That ID has the form `memstore_...`.

```
POST /anthropic/v1/memory_stores/{memory_store_id}/memories
```

Devon keeps both store IDs in his configuration and places the right one in the route, so a carrier rule becomes a memory, a text document at a path, in the carrier store.